MCP Apps are interactive apps that run inside AI clients. They are built with the Model Context Protocol (MCP), the open-source standard for connecting AI applications to external systems. Building MCP Apps is one way to start with the protocol, alongside building MCP servers, which expose data and tools, and MCP clients, which connect to those servers.